A spinner is all that event planners see while a venue-sourcing tool, built in Ruby on Claude Sonnet 5.6, makes its tool calls. The developer faked a status line with rotating canned phrases and would prefer to show what the model is actually doing.

Claude Sonnet 5.6 writes progress updates between tool calls, but longer ones arrive in `thinking` blocks that are empty of text by default. The `display` field of the thinking configuration turns the text on. It is `display_` in the Ruby SDK and `Display` in C# and Go. It takes `"summarized"` (reasoning summaries plus updates) or `"updates"` (update summaries only, with the `thinking-display-updates-2026-08-18` beta header). In the request body:

```json
"thinking": { "type": "adaptive", "display": "summarized" }
```

The interface then renders `text` blocks and non-empty `thinking` blocks in the order they arrive. The prompt can also ask the model for progress updates.